Edits that never show up in the window a user is watching are the problem behind one rule in the pdf-viewer plugin from anthropics/knowledge-work-plugins. Opening the same PDF again produces another, separate viewer with its own UUID, and commands sent to that UUID miss the original. To keep changes in the right place, the plugin's view-pdf skill instructs Claude to run `display_pdf` a single time for each document and reuse its `viewUUID` in every `interact` call.